Tightening the folder list did not immediately affect a Claude Desktop session running over SSH on a Linux or Mac host while the app was away, as of v6.6395.0, released 2026-11-17. Such a session kept doing file work in its starting folders and picked up the stricter list once the app returned. The release also made an exception for local Code sessions, whose Read tool could reach beyond the list to open a long tool result saved by that same session. Both changes concerned `allowedWorkspaceFolders`.